On Wednesday, a developer at a plant-care app deleted the agent that wrote Saturday's watering tips. The recurring job still hasn't been archived on Thursday, so a teammate assumes that it survived and will log an error on Saturday.

Neither assumption holds. The job is a scheduled deployment in Claude Managed Agents, which starts an agent session at each cron firing (beta header `managed-agents-2026-04-01`). Deleting the agent has a delayed effect: the next scheduled trigger detects that the agent is missing and archives the deployment at that moment. Archiving is terminal, so the deployment can't be modified afterward and no further sessions are created.

No deployment run is recorded either, so `GET /v1/deployment_runs?deployment_id=...&has_error=true` will show nothing for Saturday. Archiving an agent differs in timing, because it archives the deployment in the same operation.